Before shipping a "delete exception" button, a developer at a real estate brokerage has to write the confirmation dialog. The button drops the commercial agents' special rule for a listing-drafting plugin in Claude, and the dialog should say what those agents get next. Her first draft says they lose access, which is not what deletion means.

The rule is a group installation setting in the Plugins API, which serves Claude Enterprise organizations only. It is removed by putting the group's `rbac_group_` ID in the path, using an Enterprise Admin API key with `write:plugins`:

```
DELETE /v1/organizations/plugins/plugin_01Hq3vX8kZcN2mB7pR4tY9wL/installation_settings/rbac_group_01F3xQqQzXyWvUtSrQpOnMlK
```

Once the group's setting is gone from the organization-owned plugin, its members fall back to the organization-wide value, or to the setting of another group they belong to. An agent who is also in a second group with its own setting can therefore end up on that group's value.